**Edits in a linked library folder keep asking**

Yuki's mobile app has a `shared` folder that is a symlink to a library checked out elsewhere on her laptop. She runs Claude Code in `acceptEdits` mode to avoid approving each file change, yet edits under `shared/` aren't approved automatically.

Claude Code checks where a write through a symlink really lands. When the requested path is inside the session's working directories and the file it resolves to isn't, the write isn't auto-approved in `acceptEdits` mode.

Switching to auto mode, where a classifier normally reviews actions instead of the user, doesn't remove the step. For such a write, Yuki is prompted instead of the classifier deciding, unless an allow rule approves it. An allow rule applies only when both the requested path and the resolved file match. The prompt names the path the write resolves to, so she can see which library file would change.